Two integers describe a Claude model's token limits in the Claude Models API. One gives the context window, and it is named `max_input_tokens`. The other gives the ceiling on output tokens, and it is named `max_tokens`. A Python script that logs both limits for Claude Opus 4.8 with the Anthropic SDK could read:

```python
m = client.models.retrieve("claude-opus-4-8")
print("context window:", m.max_input_tokens)
print("output limit:", m.max_tokens)
```